# Pull request: make our Claude agent's history append-only

**Context.** The agent uses preserved thinking on the Claude API, where a replayed `thinking` block has to pass a prefix check confirming that the conversation before it is unchanged. Our request builder regenerates `system` and `tools` on each turn, which the check sees as an edit.

**Change 1: stable inputs.** The builder now stores `system` and `tools` per conversation and reuses them.

**Change 2: rollout.** This fix can itself be a change in conversations already running, because the stable prompt differs from the text they last received. It ships like any release touching `system` or `tools`. New conversations get the new versions, and open ones keep those of their last successful request. Safety changes and required deletions of secrets, injected text or personal data are the exceptions and still reach open conversations.

**Change 3: a path for safety updates.** Freezing inputs would otherwise leave us no way to withdraw something dangerous. A tool removed for safety is now announced by appending a `tool_removal` block, and an instruction changed for safety goes out as an appended system message.

**Change 4: recovery after a 400.** The old handler removed thinking blocks from the retry only. The next turn loaded the full history, re-sent the refused blocks and failed the same way, as did every turn after it. The strip is now deterministic and written to the conversation record.

**Reviewer checks**

- Resume a conversation saved before this release and confirm that its `system` and `tools` match its last successful request.
- Trigger a 400, recover, then send two more turns and confirm that no refused block returns.